"Define success criteria and build evaluations" is the Anthropic page to consult for tips and guidance on the groundwork that precedes prompt improvement. That groundwork has two parts relevant here. One is a clear definition of the success criteria for the use case. The other is some means of testing empirically against those criteria. Anthropic's prompt engineering guide for Claude assumes that a developer already has both, alongside a first draft prompt, before the work of refining that prompt begins.